The **Request higher limits** form in the Claude Console for Claude Platform on AWS collects five things, and rough numbers are acceptable:

* **Which models?** takes the models that need higher limits.
* **Peak tokens per minute** takes peak **Input** and **Output** tokens, not daily totals, applied to each chosen model. Cache reads stay out of **Input**, since most models don't count them toward input-token limits.
* **What are you building, and why do you need higher limits?** takes the use case, the reason, differing per-model numbers, and any tier or spend cap need.
* **Expected monthly spend** takes whole US dollars.
* **Contact email** takes one address.